**Q: If I point a pptxgenjs table at a placeholder, it inherits the placeholder's whole box and stays inside it, right?**

It doesn't. According to the pptx skill in Anthropic's anthropics/skills repository, `addTable({ placeholder })` picks up only the placeholder's x and y, so `w` must always be passed. Long tables need more care. When a table auto-pages onto continuation slides, it ignores the placeholder and runs off the slide. The skill's fix has three parts. Pass `x`, `y` and `autoPageSlideStartY`, setting the last to the same value as `y`, or continuation pages are laid out from the top margin. Give the layout a `margin` whose bottom clears the footer. Finally, fill in the titles of the continuation slides through `slide.newAutoPagedSlides`.